**Q: We keep Chat and Cowork off with `chatTabEnabled` and `coworkTabEnabled`. I heard those keys are deprecated. Can I simply delete them from our config?**

**A:** Not on their own. Claude Desktop v4.16336.0 (2026-11-03) deprecated three third-party (3P) settings: `coworkTabEnabled`, `chatTabEnabled` and `chatAdvancedFileAnalysisEnabled`. The `desktopHome` setting replaces them, and the release notes set 12:00 PM PT on December 17, 2026 as the time when the app stops reading them. Where the old keys keep both Chat and Cowork off, as yours do, removing them turns both on unless `desktopHome` is `off`. Set `desktopHome` to `off` if you want both to stay off.